**The `state` check that opens each catch-up**

`state` is the first thing to look at whenever you catch up on missed events for an organization webhook endpoint (Claude API, beta): confirm that it is `enabled`. Next, examine the resources behind every event group you use. For user profiles, that means listing your profiles by enforcement status, where a profile absent from those lists has no open enforcement action. Delivery of the two user profile events isn't live, so Anthropic doesn't send them.